**We're localizing our product copy with Claude. Once I've specified the target language, is there anything else to think about?**

Yes, cultural context. Effective communication often takes cultural and regional awareness that goes beyond pure translation, so consider who will read the text and where, as well as which language it is in. For product copy, that could mean telling Claude the region and audience you are writing for along with the language name.

General prompt engineering guidance applies too: the techniques that improve Claude's output in any task also raise quality on multilingual work. Combine them with the other multilingual practices for Claude, which are stating input and output languages explicitly and submitting text in its native script.